**Parsing a response whose opening block varies**

One MCP connector response may open with a server's tool list and the next may not, depending on whether the API asked the remote Model Context Protocol (MCP) server for its tools. That opening `mcp_tool_listing` block appears with the beta headers `mcp-client-2026-09-15` and `mcp-client-2026-11-21`. A parser that takes `content[0]` from the Messages API response can therefore pick up the wrong block. Filter on each block's `type` instead, as this Python SDK snippet does for tool output in `response`:

```python
tool_outputs = [block for block in response.content if block.type == "mcp_tool_result"]
```